**Setting the LLM, embedding model and chunk size in LlamaIndex**

Before building any index, the Claude Cookbook's multi-document agents notebook (Python, March 2, 2024) tells LlamaIndex which language model, which embedding model and which chunk size to use. Claude Opus 5.5 is registered with `Settings.llm = llm`, the Hugging Face embedding model with `Settings.embed_model = embed_model`, and a chunk size of 512 with `Settings.chunk_size = 512`. All three assignments go to one object, `Settings`, which the code obtains through `from llama_index.core import Settings`.